`tool_choice: type "tool" and "any" are not supported for this model.` is the text of a Claude API 400 error. It signals that the request tried to force tool use on a model that rejects forcing, such as Claude Opus 5.5 or Claude Fable 5.2. Two repairs exist. The first changes `tool_choice` to `{"type": "auto"}` and says in the prompt which tool is expected. Since `auto` does not guarantee a call, the code should confirm one happened and retry otherwise. The second, for a forced call that only extracted JSON, is structured outputs through `output_config.format`.